**`inferenceCredentialHelperTimeoutSec` in Claude Desktop on 3P**

`inferenceCredentialHelperTimeoutSec` bounds each run of the credential helper, the executable that Claude Desktop on 3P runs to obtain an inference token. The value is in seconds, the default is 60, and the maximum is 600. This configuration allows the longest run:

```json
{
  "inferenceCredentialHelper": "/opt/corp/bin/corp-cred-helper",
  "inferenceCredentialHelperTimeoutSec": 600
}
```

One case has a tighter limit. When the app re-runs the helper to recover a session mid-turn, marked by `CLAUDE_HELPER_CONTEXT=mid-session-refresh`, the timeout is also capped at 20 seconds.